**Stale thinking blocks and search results: can a rule just drop them?**

*My research assistant piles up old thinking blocks and tool results. I don't need a recap of them. Which compaction setting deletes them?*

Compaction is the wrong tool for that job. In the Claude API, compaction (in beta) replaces older turns with a summary that Claude writes on the server. What you describe is rule-based clearing, and the feature for it is context editing, which clears old tool results or old thinking blocks by rule instead of summarizing them. A simple way to choose: if later turns need the gist of the earlier conversation, use compaction. If old tool results or thinking blocks should be cleared without a recap, use context editing.